When the owner of a Claude for government organization wants to know which Claude models a person can use and how much that person can spend over a given period, both answers come from the same place. Model access and spending allowance are packaged together, and the package is called a seat tier. A user is either placed on a single seat tier or left unassigned.